# Pull request: add a model allowlist for browser use

**Summary.** Our service lets callers choose a Claude model. This change checks that choice before it attaches Claude's browser use tool, the client toolset that lets Claude operate webpages in a browser that we run.

**Change (Python).**

```python
BROWSER_USE_MODELS = {
    # Opus
    "claude-opus-5-6", "claude-opus-5-5", "claude-opus-5", "claude-opus-4-8",
    # Sonnet
    "claude-sonnet-5-6", "claude-sonnet-5-5", "claude-sonnet-5",
    # Haiku
    "claude-haiku-5-5",
    # Fable
    "claude-fable-5-2", "claude-fable-5-1", "claude-fable-5",
    # Mythos
    "claude-mythos-5-2", "claude-mythos-5-1", "claude-mythos-5",
}

def browser_tools(model):
    if model not in BROWSER_USE_MODELS:
        raise ValueError(f"{model} is not a supported browser use model")
    return [{"type": "browser_toolset_20260801"}]
```

**Notes for reviewers.**

- The set holds the fourteen supported models: four Opus, three Sonnet, one Haiku, three Fable, and three Mythos. The only Haiku entry is `claude-haiku-5-5`, and `claude-opus-4-8` is the only entry from before the 5 series.
- The returned list is meant for the `tools` array of a Messages API request. Its entry contains only `type`. Leaving out `name` is intentional, because the browser toolset is declared without one.
- The check covers models, not platforms. The tool is stable on the Claude API, Microsoft Foundry, Claude Platform on AWS, Amazon Bedrock, Amazon Bedrock (bedrock-runtime), and both the Anthropic managed and Google managed forms of Claude Models on Google Cloud.

**Out of scope.** Our Claude Managed Agents code path does not call `browser_tools`, since the browser use tool isn't currently available in Claude Managed Agents.